Fatima, a curriculum designer, shared her lesson-planning workflow in Claude with six colleagues. She keeps a reminder list: resend it after each revision, and cut off anyone who changes departments or resigns.

Most of that list handles itself for skills and plugins shared between users in a Claude Team or Enterprise organization. When Fatima, as the skill's owner, saves a new version, everyone it is shared with gets the update automatically the next time they use it. No resending is involved.

For the colleague moving to another department, she can revoke that person's access, which the skill's owner may do at any time. For the one who is resigning, she has nothing to do, because access is removed automatically when a recipient leaves the organization.